**"Questions not appearing" in AskUserQuestion troubleshooting**

"Questions not appearing" is the first troubleshooting entry in the interactive-commands reference of the command-development skill, part of Anthropic's plugin-dev plugin. It covers Claude Code slash commands that use the AskUserQuestion tool to prompt the user but show no prompt. The entry lists three checks: verify that AskUserQuestion is in the frontmatter's `allowed-tools` field, check that the question format is correct, and ensure that the options array has 2-4 items. A frontmatter line that includes the tool looks like this:

```markdown
allowed-tools: AskUserQuestion, Write
```